**Q: I'm writing assertions for workflow runs: every declared phase starts once, in order, with no overlap. That matches everything I've observed. Reasonable?**

**A:** It describes today's behavior in Claude Managed Agents (beta), but not a contract. The `phases` list on `workflow_run.created` holds the phases the workflow declares, and it can be empty. Currently it has all of a run's phases, which run one at a time, in list order, each at most once. The API doesn't promise any of that.

Loosen the assertions to accept several open phases at once, a started phase that isn't in the list, and listed phases that never start. No event is sent for an unstarted phase, even in a run that completes. Match each `workflow_run.phase_ended` to its start by `phase_started_id`, not by position.